`mypy` or `pyright`, run after `anthropic` 1.x is installed, flags nearly all of the edits that a Python project needs when leaving the 0.x SDK for the Claude API. That makes the output a good comparison for an inventory, meaning the list of call sites found by searching the code. The order matters, since the checker reports these problems once 1.x is in the environment. "Nearly all" also means a few edits can escape it.